Grace just joined a team building a customer portal. Her lead says Claude is "hooked up to the repo," but she doesn't know how to ask it for anything. She has a feature ticket, a design question, and a crash to deal with.

The repository runs the Claude Code GitHub Action's interactive workflow, which waits for a mention. Grace writes `@claude` in any issue or PR comment, followed by her request in plain words. She can ask for an implementation, ask a question, or ask for a bug fix:

```text
@claude implement this feature based on the issue description
@claude how should I implement user authentication for this endpoint?
@claude fix the TypeError in the user dashboard component
```

Claude replies in a comment on the same issue or PR and updates it as it works. Grace needs write access to the repository, unless the workflow specifically allows her without it.